A production planner asks Claude to connect the company's main business software and explains, "We use SAP." He expects that to be enough and is surprised that more detail is needed.

Step 1 of the `custom-connector` skill in the Claude for Manufacturing plugin identifies the system precisely: its vendor, product, version, deployment model, and who administers it inside the customer's organization. The skill says plainly that "We use SAP" is not enough. S/4HANA cloud and ECC on-prem are different problems that sit on different tiers of its access ladder, the ranked list of seven ways to reach a system. The vendor's name alone does not say which of those problems the planner has. He moves things forward by supplying the product, the version, whether it is cloud or on-prem, and who runs it. At this step the skill also directs Claude to read `reference/known-systems.md`.